Before promising a site visit, an architect wants a picture of his own calendar: which working-hour patterns he has set up, what one of them contains, and when he is already tied up. His question concerns himself as a user, not one kind of appointment.

Calendly's Claude marketplace listing includes three user availability tools under the `availability-` prefix:

```
availability-list_user_availability_schedules
availability-get_user_availability_schedule
availability-list_user_busy_times
```

By their names, the first lists a user's availability schedules, the second gets a single schedule, and the third lists busy times. All three are named with "list" or "get." The tool whose name mentions updating an availability schedule is in the Event Type group instead: `event_types-update_event_type_availability_schedule`. With Calendly added to Claude, the architect can raise his three questions in conversation.